**Q: One of my connectors stopped being authorized in a Claude Code cloud session. I'm used to fixing MCP logins from inside Claude Code, so where do I fix this one?**

Fix it on claude.ai. A connector delivered to a Claude Code cloud session uses the authorization you granted in claude.ai, so that is where you renew it. When the connector needs authorizing again, go to claude.ai/customize/connectors and reconnect it there.

This differs from the usual route for an HTTP or SSE MCP (Model Context Protocol) server that uses OAuth 2.0, where you sign in with `/mcp` in an interactive session or with `claude mcp login <name>` in your shell.